**First project with Claude here. If I skip Opus, Fable, and Mythos, can Sonnet or Haiku still decide for themselves when to reason? We haven't chosen between Google Cloud (Google managed) and Foundry hosted on Anthropic.**

Yes. The feature is called adaptive thinking: Claude weighs each request and determines whether to think and for how long. Five Sonnet and Haiku models support it through the Messages API, and the five are the same on Claude Models on Google Cloud (Google managed) and Microsoft Foundry (hosted on Anthropic). They are Claude Sonnet 5.6, Claude Sonnet 5.5, Claude Sonnet 5, Claude Sonnet 4.6, and Claude Haiku 5.5.

If you pick Claude Sonnet 5.5 or Claude Haiku 5.5 and want less thinking, lower the effort level, because prompts don't reliably reduce it on those models.